A short-lived Anthropic access token that begins with `sk-ant-oat01-` and acts as a service account is what a workload receives in trade for its identity provider's JWT. Anthropic issues it after two checks: the JWT must verify against the issuer's public key set (JWKS), and it must satisfy the match conditions of the federation rule that targets that service account. The reply is shaped according to RFC 6749 §5.1, and the request uses the `jwt-bearer` grant from RFC 7523. In Workload Identity Federation for the Claude API, the Anthropic SDK performs this trade at `POST /v1/oauth/token`.